**The `xlsx` Skill in a Messages request**

`xlsx` is the `skill_id` of Anthropic's pre-built Agent Skill for Excel files. It is listed in the `container` parameter of `client.messages.create` with `type` set to `anthropic` and an optional `version` such as `latest`. Skills require the code execution tool, so `tools` includes `code_execution_20250825`. This Anthropic Python SDK request uses `claude-opus-5-6`:

```python
client = anthropic.Anthropic()

response = client.messages.create(
    model="claude-opus-5-6",
    max_tokens=4096,
    container={
        "skills": [{"type": "anthropic", "skill_id": "xlsx", "version": "latest"}]
    },
    messages=[
        {
            "role": "user",
            "content": "Create an Excel file with a simple budget spreadsheet",
        }
    ],
    tools=[{"type": "code_execution_20250825", "name": "code_execution"}],
)
```